Key failure and recovery emails are a second channel alongside the `external_key.failed` and `external_key.recovered` events of Claude API organization webhooks (beta). When a customer-managed encryption key fails or recovers, Anthropic usually emails the members of your organization who can manage encryption keys. In the failure email, you'll find workspaces that your key management service (KMS) recently refused, though the list might leave some of them out.